"If you approach it that way internally, you'll lose your team" is the warning given to nonprofit leaders who treat AI as only a way to cut headcount. The alternative is a different conversation, in which AI is automation that leaves staff more time for the work they were trained for. This was the first point of advice on adopting AI for mission-critical work from William Bondurant, CTO of RAINN, the Rape, Abuse & Incest National Network.